Before any request can reach an MCP server in your private network, a deployment on your side must dial in to Anthropic with a secret token, and a CA certificate must be active on Anthropic's side. The deployment is called the tunnel stack, the secret is the tunnel token, and the object holding the certificate is the MCP tunnel (a Claude Platform research preview). If either condition is unmet, the entry you made in the Claude Console exists but carries nothing.